Omar, who manages a family print shop, has already recorded how he likes documents delivered and doesn't want to restate it every Monday. The marketing-monday skill in Anthropic's Small Business plugin tells Claude to check the `Output preference` stored in the `## Business context` block and to deliver the merged growth brief that way, in addition to the page in chat. The rule comes from the plugin's shared style guide, `shared/artifact-style.md`, and the skill never defaults to a markdown file. If Omar's preference is "Best for skill," marketing-monday uses the visual artifact, an HTML page in the house style. Its reasoning is that "a weekly brief is scanned, not filed."